**Migration note: replacing `curl` calls to the Claude API with `ant`**

A `curl` call spells out a URL, headers and a JSON body. The Anthropic CLI, `ant`, expresses the same request as a subcommand, and each part of the old call has a new home.

*The URL path becomes a resource and an action.* Every command has this shape, with the bracketed subresource being optional:

```
ant <resource>[:<subresource>] <action> [flags]
```

Listing models is therefore `ant models list`, and listing a session's events is `ant beta:sessions:events list --session-id session_01...`.

*The JSON body becomes flags.* A hand-written body such as

```json
{"model": "claude-opus-5-6", "max_tokens": 1024, "messages": [{"role": "user", "content": "Hello"}]}
```

turns into

```sh
ant messages create --model claude-opus-5-6 --max-tokens 1024 --message '{role: user, content: "Hello"}'
```

The `--message` value uses relaxed YAML with unquoted keys; strict JSON is accepted as well.

*The `anthropic-beta` header usually disappears.* Agents, sessions, environments, deployments, vaults and memory stores are beta resources, and their commands begin with `beta:`. The CLI sends the matching header on its own:

```sh
ant beta:agents retrieve --agent-id agent_01...
```

Pass `--beta <header>` only when you intend to override the header that `ant` would choose.

*The host moves to a flag.* A script that pointed `curl` at a different API host passes that host to the global `--base-url` flag.

For a call not covered here, `ant --help` names the available resources, and `--help` after a subcommand, as in `ant messages create --help`, shows the flags that replace the body fields.